# Troubleshooting: Add Project Tag Value Requests That Fail

This entry covers `POST /v1/organizations/apps/project_tag_keys/{project_tag_key_id}/values`, the Claude Admin API endpoint that adds a value to a project tag key's list. The project tags API is in beta for eligible Claude Enterprise organizations.

**Where to look first.** The endpoint's specific error code is in `error.details.error_code` of the response body. Five codes arrive with HTTP 400: `cmek_key_disabled`, `invalid_tag_value`, `tag_key_archived`, `tag_key_not_list` and `too_many_listed_tag_values`. One arrives with HTTP 403: `sandbox_egress_restricted`. The general HTTP errors can also occur.

**Symptom: the call returns `404`.**
Check two causes. The request may be missing the required header `anthropic-beta: ce-project-tags-2026-10-09`, or your organization may not have access to project tags. Because the SDKs and the `ant` CLI add the header for you, a missing header points to a hand-built request such as a curl command. If the header is present, look at the organization's access.

**Symptom: `400` with `tag_key_not_list`.**
The key's `allow_any_value` field is `true`, meaning that it accepts any value. For such a key the API neither lists values nor adds them. If the key should have a fixed list, an owner can switch it to a list in claude.ai's settings.

**Symptom: `400` with `tag_key_archived`.**
The tag key itself has been archived, and no values can be added to it. The restriction reaches projects too: a project's value for an archived key can only be removed or sent back unchanged. Changing the text of `value` will not help, because the problem is the state of the key.